An application written for Claude Haiku 4.5 may start getting 400 errors from the Claude API after a model upgrade. If it prefills the assistant turn, it should finish `messages` on a user turn and rely on structured outputs. Sampling parameters set to non-default values have to go. Any `budget_tokens` gives way to `output_config.effort` combined with this setting:

```json
{"thinking": {"type": "adaptive"}}
```

The model that enforces these three rules is Claude Haiku 5.5.